# In-app AWS sign-in for Claude Desktop on 3P: the first launch

Claude Desktop on 3P can use Claude models on Amazon Bedrock, and in-app AWS sign-in is one of the ways an IT administrator can authenticate users to it. The approach suits a broad rollout to people without AWS tooling, because users sign in through AWS IAM Identity Center from inside the app and need no AWS CLI.

**What turns it on.** The feature depends on four configuration keys whose names begin with `inferenceBedrockSso`. Once all four are set, the app presents a **Sign in with AWS** page at first launch. A partial set does not enable in-app sign-in.

**What the button does.** Clicking it begins an OAuth device-authorization flow with the OIDC endpoint of the organization's IAM Identity Center. The AWS access portal opens in the system browser while the app displays a short verification code. That code lets the user confirm that the prompt in the browser matches the app that requested it.

**Who checks the user's identity.** IAM Identity Center redirects the user to whichever identity provider the organization has configured. The provider can be Entra ID, Okta, Google Workspace, or the directory built into Identity Center.

**What the app keeps.** A successful sign-in yields an IAM Identity Center access token and a refresh token. Claude Desktop stores both encrypted with the operating system's secure storage, which is Keychain on macOS and DPAPI on Windows. It then dismisses the sign-in page.